**Does the self-hosted Claude Managed Agents server ignore config keys it can't use? Mine won't boot after I left a few extras in.**

It doesn't ignore them. Three kinds of misplaced setting prevent startup:

- **An unknown key in the settings file.** The error tells you where the key is.
- **An "environment only" setting written in the file.** Remove it and supply it as a variable.
- **A setting tied to a provider, store, or secret manager you aren't using.** One labeled "`bedrock` only" works solely with that provider, and setting it while a different one is in use stops the server.

A related label is "file only," which marks a setting that has no environment variable, so the YAML file is the place to set it.